A newsroom's archive project tags old articles with Claude in bulk. The batch ends with three declined articles, and an editor wants them finished before lunch. The developer's script would put those three in a fresh batch and start waiting again.

On Claude Platform, a second batch is one of two ways to retry. Batch processing runs Messages API requests asynchronously, which involves a wait. For a few refusals, the developer can send them as normal, direct Messages API requests and skip that wait.

The preparation stays the same. The script finds results of type `succeeded` whose stop reason is `refusal`, looks up each original prompt by `custom_id` because results don't include the request, and names another model such as `claude-opus-4-8`. Only the last step differs: each of the three articles goes out as an ordinary request instead of an item in a batch.